As a default, `eager_input_streaming: true` (unbuffered streaming of tool input) belongs on every user-defined tool in a streamed Claude API request. Streaming here means `client.messages.stream(...)`, `stream=True`, or a tool runner with streaming on. Three exceptions apply:

- Non-streaming requests, where the field is ignored.
- Server tools such as `web_search`, `code_execution` and `mcp_toolset`, where it is not a valid field.
- Clients that have no way to handle invalid JSON.